Rosa runs a small bakery and asks Claude to sketch a one-page website for her holiday menu. She expects a wall of text to copy out of the chat, and she worries about finding it again next week.

Claude can deliver the site as an artifact. A Claude artifact is anything Claude makes for you that you would put in front of someone. That covers designs, decks, documents, code snippets, single-page websites, images, diagrams, flowcharts, dashboards, and small interactive tools. Rosa's website opens in its own window beside the conversation, where she can edit it, return to it later, and share it with others.

Artifacts are available on Free, Pro, Max, Ultra, Team, and Enterprise plans. They require Cloud code execution and file creation (called Create and edit files in the updated Settings layout) to be turned on. Rosa can ask for one in any conversation with Claude.